Match reports for an amateur football league are written by one agent, which passes score lookups to a helper agent. The league's identity administrator asks the developer which identities to approve for the results tool. The developer is about to send only the main agent's ID.

That list is too short. With workload authorization grants, a beta feature of self-hosted Claude Managed Agents, the server gets an OAuth access token for each agent by trading a signed grant at the authorization server that protects the MCP server. That authorization server has to allow the ID of the agent and also the ID of every subagent that calls the MCP server. The approval is specific to that MCP server and to the scope. The developer therefore sends both IDs, the results MCP server and the scope being requested.